**Our quickest Claude API setup passed the quality bar easily. So it can be a result of the latency search, right?**

Quality is only one of three tests. In a measured latency search, a configuration (one mix of model, effort and thinking) is judged together with the combination of other changes it carries. To be eligible as a result, it must clear the quality bar by the decision rule written down after the baseline run, hold any limit set on the second wait (a wait tracked besides the one being optimized), and stay within the cost limit per task. Your quickest setup is out if it breaks the second-wait limit or exceeds the cost limit, however well it scores on quality.